A design agency invites clients by email to review proposals built in Claude. The agency's IT lead wants a monthly tally of how often those guests save a copy, and he currently matches names against the staff directory by hand.

That matching is unnecessary. In the Compliance API activity feed (`GET /v1/compliance/activities`), each `claude_artifact_exported` activity has a boolean named `actor_outside_organization`. It is true when the person who exported belongs to a different organization than the artifact owner's organization, as with someone invited to the artifact by email. The activity is recorded in the artifact owner's organization, so the agency's own feed is the place to look. The field is always present.

He filters with `activity_types[]=claude_artifact_exported`, keeps the records where `actor_outside_organization` is true, and groups them by `claude_artifact_id`. The artifact's title, file name and contents are not recorded.